**Changing Claude Code settings by describing the change**

Allowing a command, setting an environment variable and adding a hook are all changes to a Claude Code `settings.json` file, and Claude can make such edits for you from a description in words. The skill that takes your request and edits the matching file is `/update-config`. Options like the theme or the model belong to a different command, `/config`, so go there for those.